Stuck between AI vendors for a new product, a VP of engineering wonders what signals beyond a feature comparison might help. Pendo's path to Claude Managed Agents turned on one such signal: what its own engineers chose. Zain Lakhani, Pendo's Chief AI Officer, said the company started its Novus product with a different provider and tried to build its own harness around it. Pendo then noticed that, internally, nobody on its engineering team was using that provider for their own coding. That led Pendo to look at Claude Code, and from there it found Claude Managed Agents, the suite of APIs for cloud-hosted agents that Novus now runs on.